A freelance technology reporter named Tobias is drawing a chart of which organizations house the open standards used by AI agents. He has two standards on sticky notes and isn't sure whether they belong in one box or two, or which larger organization goes above them.

One box is enough. The Agentic AI Foundation is the home of both Agent Skills and the Model Context Protocol, and the foundation itself sits under the Linux Foundation. Agent Skills is the open standard that gives agents specialized knowledge and workflows. When Anthropic announced its donation on Oct 22, 2026, it described the Agentic AI Foundation as "the same home as the Model Context Protocol."

Tobias's chart therefore has three levels. The Linux Foundation goes at the top, the Agentic AI Foundation goes beneath it, and Agent Skills and the Model Context Protocol sit side by side at the bottom.